A .docx or .pdf copy of a prospect's intake documents is made only on request in Anthropic's Claude for Financial Advisors plugin. The offer to convert covers what the prospect will read, namely the Prospect Summary and the What-to-Expect Memo, and Claude raises it with the advisor once the files have been handed back. The internal Analyst Handoff, meant for the firm's analysts, can remain in markdown whatever the advisor answers. This question closes the plugin's prospect-intake skill.